**Charting a Lanham Act trademark count**

Likelihood of confusion among relevant consumers is judged under a multi-factor test that differs by circuit, with Sleekcraft, Polaroid and du Pont among the versions. That caveat accompanies a three-part baseline for claims under 15 U.S.C. §§ 1114, 1125(a): a valid, protectable mark owned by the plaintiff, a similar mark used in commerce by the defendant, and likely confusion. A § 43(a) plaintiff is helped by registration without needing it. The list appears in `element-templates.md`, a reference file of the claim-chart skill in the litigation-legal plugin of Anthropic's claude-for-legal repository. Patent infringement belongs in that skill's patent mode instead.